**Following a mention to another doc or tab in Claude Docs**

Pressing plain Return (Enter on Windows) on a selected mention of another doc, or of one of a doc's tabs, won't take you there in Claude Docs. Arrow onto the mention so that it's selected and use the modified shortcut: Option+Return on Mac, Alt+Enter on Windows. View-only docs work differently. In those, you reach a mention by pressing Tab, and Return alone is enough to open it.